`high` effort captures most of the capability gain on Claude Fable 5.2. Going from `medium` to `high` raised scores on most of the coding and knowledge-work evaluations that Anthropic tracks, at the cost of more tokens and more time. Drop to `medium` wherever your own evals hold. Above `high`, at `xhigh` and `max`, the gains are uneven and depend on the task.